**Q: I'm wrapping the Anthropic Go SDK's workspace service account calls. What are the signatures for getting, updating and removing one account in a workspace?**

All three are on `client.Organization.Workspaces.ServiceAccounts` in the Anthropic Go SDK (anthropic-sdk-go), and all three call /v1/organizations/workspaces/{workspace_id}/service_accounts/{service_account_id}. After the context, the positional argument is `serviceAccountID string`, not the workspace ID, followed by a params struct. `Get` uses GET with `anthropic.OrganizationWorkspaceServiceAccountGetParams`. `Update` uses POST with `anthropic.OrganizationWorkspaceServiceAccountUpdateParams`. `Remove` uses DELETE with `anthropic.OrganizationWorkspaceServiceAccountRemoveParams`. `Get` and `Update` return `*anthropic.ServiceAccountWorkspaceMember`, while `Remove` returns `*anthropic.OrganizationWorkspaceServiceAccountRemoveResponse`. Every method also returns an error.

```go
var query anthropic.OrganizationWorkspaceServiceAccountGetParams
account, err := client.Organization.Workspaces.ServiceAccounts.Get(ctx, serviceAccountID, query)

var body anthropic.OrganizationWorkspaceServiceAccountRemoveParams
removed, err := client.Organization.Workspaces.ServiceAccounts.Remove(ctx, serviceAccountID, body)
```